**Where is the specific error code when a token count request fails?**

*New to the Claude API. My call to the token counting endpoint failed, and the HTTP status alone doesn't tell me much. Is there something more precise to check?*

Look inside the response body at `error.details.error_code`. That is where `POST /v1/messages/count_tokens` reports its specific error codes, such as `tool_name_conflict` or `media_processing_failed`. Both of those arrive with HTTP status 400, as do many other codes, so the value of `error.details.error_code` is what tells them apart.

Your error handling should also cover the general HTTP errors. Any Claude API method can return those, and the token counting endpoint is no exception.